A hobbyist's server fetches data from a weather service that needs an API key. Since his tool can already pop up a little form while it runs, he considers adding a text field where users paste their key the first time.

That form is produced by elicitation in MCP (Model Context Protocol), and this use is forbidden. The elicitation reference of the `build-mcp-server` skill in Anthropic's `mcp-server-dev` plugin states it as a spec requirement: "MUST NOT request passwords, API keys, or tokens via elicitation". According to the skill, such secrets go through OAuth or through `user_config` with `sensitive: true` in MCPB, not through runtime forms. MCPB is the bundle format that packages a local stdio server with its runtime. If he ships the weather server as an MCPB bundle, the key belongs in a `user_config` entry marked `sensitive: true`.